**I assumed the `agent` field on a Managed Agents thread always shows my agent's latest definition. Does it?**

It shows a snapshot. In the Claude API's beta Managed Agents sessions, the `agent` field of a session thread object is the resolved agent definition as captured when the thread was created.

It also has more than one shape, so check `agent.type` before reading other fields:

- `"agent"`: a resolved agent definition with an `id` and a `version`
- `"advisor"`: a platform advisor roster entry, a model the session's primary thread may consult mid-turn
- `"inline"`: an agent defined inline, with no Agent resource and so no `id` or `version`

You see this field on the thread object that the Archive Session Thread endpoint returns.